Workspaces on Claude Platform are subdivisions of an organization that organize its API usage. A workspace can stand for a project, an environment, or a team, while billing and administration remain centralized for the organization as a whole. Each workspace created in addition to the default one can be given its own members, service accounts, Developer API keys, and resource limits.